**Reading a pause request from Claude**

```json
{ "type": "tool_use", "id": "toolu_02", "name": "wait", "input": { "timeout_seconds": 120 } }
```

Here Claude asks to pause for at most 120 seconds. The input is optional, covers this pause alone and isn't acted on by the Claude API. The surrounding response stops with `stop_reason` `tool_use`, just as for any tool that your application runs. Don't count on an accompanying `text` block, because words written before the pause aren't always delivered that way. With async tools on a model that supports them, this block is known as a wait call.